**What background does the pK-12 Train the Trainer course expect me to bring?**

It expects what you gain from completing AI Fluency for pK-12 Educators, the main course that comes before it. That course supplies three things: the 4D Framework, the guardrails, and the judgment to use AI well in your own practice. AI Fluency for pK-12 Train the Trainer, on Claude Academy, builds on those three and points them toward other people, so that you can facilitate a session for colleagues. If you finished the main course, you already have the foundation. If you haven't taken it, begin there, because the trainer kit assumes that your own fluency is in place.